Marcus maintains an open-source library and lets Claude Code send helpers to read third-party web pages and downloaded files. He never sees most of that text, and he wonders whether something planted in it could come back looking like orders for his main conversation.

Claude Code's subagent output scanning targets this route. A subagent is a helper working in its own context, and it may read files, web pages, or command output the user never reviewed. Such text can carry instructions aimed at the main conversation, so Claude Code scans each subagent's final report before Claude reads it.

The scan never removes or rewords anything. It makes two kinds of change: it inserts backslashes into text imitating Claude Code's own output, and it prepends a marker line. It doesn't judge whether content is malicious, so Marcus should still restrict what his subagents can reach.